Three tools are listed on the Claude marketplace page for the plugin that connects Claude to a user's Spinach AI meeting history. One is called Search, another is called Fetch, and the remaining one is TestConnection. The plugin that supplies this set of three to Claude is Spinach AI, listed in the marketplace on claude.com.